**Our deals run on Datasite. My understanding is that the Corporate Counsel Plugin doesn't include it out of the box and we'd have to add it ourselves. Correct?**

Correct. Anthropic's Corporate Counsel Plugin (`corporate-legal`, in the claude-for-legal repository) lists Slack, Google Drive and Box as the integrations it ships with, and Datasite is not among them. The README says that Intralinks, Datasite and other VDR (virtual data room) connectors can be added to `.mcp.json`, the file where MCP servers are configured, "when partner URLs are available." Adding Datasite therefore depends on that URL being available. Of the three shipped integrations, Box is the one described as handling data room and document management.